A backend developer at a small online shop keeps orders and customer records in a MySQL database hosted on Cloud SQL. She wonders whether the Claude marketplace has anything that reaches that database and works with the records inside it.

The marketplace lists a plugin for this called Cloud SQL MySQL. Its description reads: "Connect and interact with a Cloud SQL for MySQL database and data." That sentence names two things the plugin deals with, the database itself and the data it holds, and her shop's setup is the kind of database it names.

To find it, she opens the listing at claude.com/marketplace/plugins/cloud-sql-mysql. The page carries the name Cloud SQL MySQL, the description and an install option.